**What identifying attributes come attached to Claude Code telemetry? I want to break my dashboards down by OS and architecture.**

Claude Code attaches OpenTelemetry resource attributes, which are labels describing where the data came from, to its metrics and events. For your breakdown, use `os.type` (values such as `linux`, `darwin` and `windows`), `os.version`, and `host.arch` (values such as `amd64` and `arm64`). You also get `service.name` and `service.version`. The `wsl.version` attribute shows up only when Claude Code runs on Windows Subsystem for Linux, so expect it to be missing elsewhere. Two more attributes, `host.name` and `host.id`, hold the machine's name and ID, and both are off by default. The meter name is `com.anthropic.claude_code`.